**Letting anyone draft prompts while production stays reviewed**

Teams using Claude Managed Agents often want prompt experiments to be cheap while live traffic changes only after sign-off. Creating versions can stay open to everyone, because a new v2, v3 or v10 receives no traffic as long as production never requests the latest version. The control point moves to a config value holding the version number production passes when it creates sessions, and edits to that value go through ordinary review. This pattern is version pinning under change control. It works only if every production caller pins, since a caller using the bare agent ID picks up new versions on its next session.